The `virtual-agent/android` skill is part of the partner-built Zoom plugin, a Claude plugin for planning, building and debugging Zoom integrations, kept in Anthropic's knowledge-work-plugins repository on GitHub. Its subject is integrating Zoom Virtual Agent into an Android app through a WebView. The skill's description names four uses: Java/Kotlin bridge callbacks, native URL handling, relaying `support_handoff`, and lifecycle-safe embedding. The file sits at `partner-built/zoom-plugin/skills/virtual-agent/android/SKILL.md`.